**Layout of the `paper` colors mod**

`paper` is an example of a hand-written Claude Code mod that recolors the Desktop app's Code tab, and it requires Claude Code v2.1.324 or later in that tab. Its files are:

```text
~/.claude/skills/paper/.claude-plugin/plugin.json
~/.claude/skills/paper/hooks/hooks.json
~/.claude/skills/paper/hooks/register.js
~/.claude/skills/paper/hooks/make-colors.js
~/.claude/skills/paper/hooks/make-colors.d.ts
```

`plugin.json` is the manifest, `hooks.json` points to the code, and `register.js` is the code. A mod under `~/.claude/skills/` loads when a session starts, so start a new local session in the Code tab to see the colors.